**Q: I copy tool entries verbatim from my config into inline definitions, and some have both `defer_loading` and `cache_control` set. Which options survive the move?**

Under the `inline-tools-2026-09-15` beta header on the Claude Messages API, the `definition` inside a `tool_definition` is a regular `tools` entry and accepts its usual configuration, `cache_control` and `defer_loading` included. Three rules constrain the caching option:

- A deferred definition, one with `defer_loading: true`, can't carry `cache_control`, so fix the entries that set both.
- `cache_control` may go on the `tool_addition` block or inside the definition, never in both places.
- Wherever you put it, it counts toward the request's limit on cache breakpoints.

Budget for that last point if your system prompt or messages already use breakpoints. Defining tools in a `role: "system"` message works on models that support mid-conversation system messages, such as `claude-sonnet-5-6`.